**What the bucket region controls**

The region of a customer-owned storage bucket sets where your cloud provider stores the bucket's objects. Customer-owned storage is the Enterprise Frontier Safeguards (beta) feature on Claude Platform that keeps a workspace's Sealed Safety Data in a bucket in your own cloud account. Picking a region for that bucket leaves two things as they were: where model inference runs, and where Anthropic processes your data.